**`shared.anchor_task` for ELA: what goes in it?**

Two things go in it: the shared text and the essential question. That rule comes from the ELA mapping of `differentiation.json` in `k12-lesson-differentiation`, the skill in Anthropic's anthropics/k12-teacher-skills repository that adapts a lesson into below, at and above proficiency-level tiers. The name is easy to confuse with `anchor_activity`, which is a different item in the same skill. The `anchor_activity` block is the "If you finish early" task printed identically on all three student materials, while `shared.anchor_task` holds the lesson's shared text plus its essential question.